**Q: I'm embedding srt on Linux and set `"denyRead": ["/**/*.pem"]`, yet the `.pem` files are still readable and I saw no error. Why?**

On Linux, Anthropic Sandbox Runtime (srt) needs a literal directory from which to start expanding a `denyRead` or `allowRead` glob; a relative pattern starts at the current directory. A pattern with a wildcard in its first path component, such as `/**/*.pem` or `/opt*/keys/**`, is skipped. A skipped pattern hides nothing: as a `denyRead`, or as the path of a `mode: "deny"` credential file, it leaves every matching file readable. `SandboxManager.getLinuxGlobPatternWarnings()` returns each such entry as configured, after the skipped write patterns, so your embedding code can show it. The only other sign is a line printed under `SRT_DEBUG`.